A pause on a self-hosted Claude Managed Agents server applies to the agent named in the request. A coordinator, meaning an agent whose sessions use the paused agent as a subagent, is not paused with it. The pause therefore doesn't protect the files in the `/workspace` volume of a coordinator that nobody paused. Such coordinators are the ones whose sessions have the agent in `agent.multiagent` (`Agent.Multiagent` in C# and Go).